**Data extraction pipeline: cover every expected format**

The data extraction pipeline is the part of a legal summarization system that turns incoming files into text for Claude. Anthropic's example demonstrates only PDF extraction, using the `pypdf` library in its Python version. Production input is usually broader, since documents might come as PDFs, Word documents, text files or other formats. Before deployment, confirm that the pipeline can convert all of the file formats it is expected to receive.